Organizations with customer-managed encryption keys cannot create a Claude Tag Bundle, a named set of access for Claude in Slack, through the beta Create Bundle endpoint of the Claude Tag API. The restriction also reaches organizations that may use those keys. In both cases the status is HTTP 400, but the code differs: an organization that uses the keys receives `cmek_operation_unsupported`, and one that may use them receives `cmek_not_ruled_out`.